Two colleagues at a publishing house both message Claude privately in Slack. Lena linked her Claude account months ago, while Omar, a freelance copy editor, never has. Their workspace admin wants to know who pays for each conversation.

Claude Tag treats one-to-one DMs separately from channel work, and the answer depends on whether the sender has connected a Claude account. Lena's DM bills to her own seat and not to the organization's usage balance, so her seat's usual limits apply instead of the Claude Tag spend limit. A DM from a member like Omar, who hasn't connected an account, can bill to the organization's usage balance, capped by the limits for each member. Channel work always goes to the organization's usage balance, whoever asked for it.